**Encryption keys section in claude.ai**

**Encryption keys** is a section of the Data and privacy page (https://claude.ai/admin-settings/data-privacy-controls), found under **Organization settings** in claude.ai. A Claude Enterprise organization copies its compartment ID from its key in this section. The organization has exactly one such ID. A compartment ID is the value entered in the compartment condition of an AWS KMS key policy for a customer-managed encryption key (CMEK).